**Steering Claude to the right parts of your brand docs**

When Claude Cowork builds a brand skill (a reusable command like /on-brand) from a folder of documents, Claude may be left guessing which material counts as brand. You can remove that guesswork and have it start with the sections that matter to you. The technique is to list what the skill covers in the prompt, for example "enforce our color tokens, typography, spacing, and voice rules."